Unlimited liability, a missing data-breach carveout, uncapped indemnity and auto-renewal without notice are common risks in vendor contracts, and they can be spotted without knowing a particular team's negotiating positions. They serve as the sample risks for a first-principles review, the kind run when a team has configured no playbook. The skill that lists them for this purpose is vendor-agreement-review, from the Commercial Counsel plugin in the anthropics/claude-for-legal repository.